The director of a small policy office in a national agency has a pile of documents to review, research to finish and drafts to write, and no approval to hire. He asks what an AI system could take on without taking decisions away from his people.

Anthropic says this is a common position, since government teams have more work than headcount allows. It presents Claude as added capacity in five kinds of work: document review, research, drafting, case processing, and coding. Claude does this work with reasoning that teams can review before they decide, so the director's staff still make the call. According to Anthropic, that frees staff for the people and policies they serve.

The company also says that local governments, national agencies, and international institutions rely on Claude.